Every few weeks Fatima, a staff designer at a logistics company, writes another design spec with Claude. Each time she finds her template again, retypes the same instructions about how the spec should look, and explains the background from scratch.

Because she writes specs regularly, she should create a project in Claude Cowork. The starting point is her working folder, the single folder on her machine that holds the exported Slack threads, meeting notes and screenshots, which Claude reads from and writes the assembled spec back to. Fatima creates a project from that folder. Her spec template, her instructions and memory then stay attached, so they are in place the next time she asks Claude to assemble a spec.